An exact string comparison on a tool call parameter can stop matching after a move from Claude Haiku 3.5 or Claude Haiku 3 to Claude Haiku 5.5. A check that expects the first value below fails if the model's tool call supplies the second:

```text
"report.txt"
"report.txt\n"
```

Claude API code that does this kind of matching should tolerate the extra character at the end. The behavior behind it is trailing newline retention: Claude 4.5 and later models, Claude Haiku 5.5 among them, keep trailing newlines in the string parameters of tool calls.